**How to send one or more images to Claude on Amazon Bedrock in Python**

1. Check the files. The Claude Academy course "Claude with Amazon Bedrock" caps each image at 3.75MB and at 8000px in height or width. It also allows no more than 20 images in one request, adding up every message in that request.

2. Read the file in binary mode (`"rb"`) to get its bytes.

3. Build the user message as a list of message parts. An image part has the key `image`, which holds the `format` and a `source` containing the `bytes`. A text part with the question sits beside it. Here `add_user_message` is the helper function that the course's examples use to add a user message to the `messages` list.

```python
with open("image.png", "rb") as f:
    image_bytes = f.read()

add_user_message(messages, [
    {
        "image": {
            "format": "png",
            "source": {"bytes": image_bytes}
        }
    },
    {"text": "What do you see in this image?"}
])
```

4. For several images, add one image part per picture to the same message. Claude can then compare the pictures, analyze how they relate or answer a question that depends on all of them.

```python
with open("first.png", "rb") as f:
    first_bytes = f.read()
with open("second.png", "rb") as f:
    second_bytes = f.read()

add_user_message(messages, [
    {"image": {"format": "png", "source": {"bytes": first_bytes}}},
    {"image": {"format": "png", "source": {"bytes": second_bytes}}},
    {"text": "Is there a common theme between both images?"}
])
```

This second message uses two of the 20 images that the request may hold, and any images in earlier messages of the request count toward the same total.